On a Claude Tag Bundle's repositories or plugins, `503` is no proof that the change was discarded. The Claude Tag API (beta, Claude Enterprise organizations only) might have stored part or all of a repositories change, or might have stored the plugins change. Start by reading the list again to see what it now holds. Retry with exponential backoff only if you still need the change, and cap the number of retries, since some causes last.